Plugin controls, the settings an organization uses to restrict Claude Code plugins, determine what a user can load as a mod (a plugin that runs code inside Claude Code). With none in place, three routes are open: any marketplace, any directory passed with `--plugin-dir`, and a mod that Claude writes during a session. Whether the organization has no controls, a marketplace allowlist, or an allowlist plus `disableSideloadFlags`, a mod can also arrive in a plugin synced from claude.ai. It can arrive in a skills-directory plugin as well, unless the allowlist leaves out `skills-dir`.